# Worked Example: From One Folder to a Differentiated Lesson with Claude for Teachers

"Understand My Classroom, Build Tomorrow" is a Claude for Teachers workflow that follows a high school teacher as he plans for a class with several groups of students. Claude for Teachers is Anthropic's product for classroom teachers, free for verified US K-12 educators.

**Starting point.** The teacher wants differentiated lessons, in which each student group receives work matched to its needs. He begins with class data he already has.

**What he hands over.** He gives Claude a single folder containing three things:

- scores
- attendance
- grouping notes

More generally, Claude for Teachers can plan from whatever class data a teacher already keeps, including the roster and the teacher's own notes alongside scores and attendance.

**What Claude does.** Working from the folder, Claude builds an understanding of the classroom and then uses that understanding to plan differentiated lessons.

**What comes back.** The teacher receives two results. One is a class report. The other is a lesson that gives every group of students the personalized work it needs.

**The final step.** Choosing what students actually see is the teacher's job. Claude produces the report and the lesson, and the teacher decides which parts reach the classroom.